"Raw Audio Capture" is a Windows example in the video-sdk skill of the Zoom plugin, which lives at partner-built/zoom-plugin in Anthropic's knowledge-work-plugins GitHub repository. The file is `skills/video-sdk/windows/examples/raw-audio-capture.md`. It gives C++ code for capturing raw PCM audio, meaning uncompressed audio samples, from Zoom Video SDK sessions. As its official sample, the example names `VSDK_getRawAudio`, which is found in the zoom/videosdk-windows-rawdata-sample GitHub repository.